Before asking his manager to approve a new expense, an analyst at a travel agency wants to see exactly what an AI-visibility and site audit report would contain. He has no account, no key, and no time for configuration.

The Website Auditor plugin for Claude offers a way in that needs none of those. One of its tools, `get_sample_audit`, works with no API key and nothing to set up. According to the plugin's marketplace listing, it returns a complete sample report "in the exact shape a real audit returns", so he can judge the format before anyone pays.

What comes back is a sample and not an audit of the agency's site. For that step, the agency would need a Website Auditor subscription at $10/month.